**Q: Our OAuth server is behind a source IP allowlist, so we're routing Claude's OAuth calls through MCP Tunnels. The auth server's discovery metadata is done. What does the MCP server itself need to advertise?**

Point it at the tunnel issuer, not at your allowlisted hostname. MCP Tunnels (private beta) connects Claude to MCP servers in a private network. In its split-endpoint OAuth setup, backend-to-backend calls go through the tunnel, and only the browser-facing `authorization_endpoint` stays on your existing host. Your MCP server's `/.well-known/oauth-protected-resource` should return:

```json
{
  "resource": "https://mcp.<tunnel-id>.tunnel.anthropic.com",
  "authorization_servers": [
    "https://auth.<tunnel-id>.tunnel.anthropic.com"
  ]
}
```

The `mcp` and `auth` subdomains match the route keys in your MCP Gateway configuration, and the `authorization_servers` entry is the same URL as the `issuer` in the auth server's metadata.